A marketing manager, Jonas, is adding several skills to a plugin and worries that all of their text will be in context in every conversation, including a large library of past campaign briefs.

The create-cowork-plugin component schemas in Anthropic's anthropics/knowledge-work-plugins repository describe three progressive disclosure levels, which determine when each part of a skill is loaded. The first level is metadata, meaning the name plus the description at about 100 words, and it is always in context. The second level is the `SKILL.md` body, the core knowledge at under 5k words, which loads when the skill triggers. The third level is bundled resources, meaning references, examples and scripts, which are unlimited in size and load as needed.

Only the short metadata of each skill is present all the time. Jonas's campaign library belongs at the third level, in the skill's `references/` directory.